**Q: My prospect list mixes confirmed emails with a few that were guessed from a pattern. What is Claude supposed to do with those before anything goes out?**

Under the outreach-composer skill in Anthropic's Small Business plugin, Claude should tell you how many addresses are inferred rather than verified, recommend confirming them first, explain the risk to your sending domain, and let you choose between all contacts and only the verified ones. The skill's gotchas file gives this model:

```
⚠ 3 of 12 contacts are inferred, not verified. Recommend confirming those
first — bounces at volume hurt your sending domain for months, including your
customer mail.

Approve all 12, or just the 9 verified?
```

The decision stays with the owner. The risk is spelled out because, according to the file, owners cannot be expected to know it.